A tutor's question about worksheet stock shows up in the replacement containers' log before the tutoring company's developer has sent a single test of her own. She suspects a routing bug.

This is expected during a no-gap Docker Compose change to a Claude Enterprise MCP tunnel, where a second Compose project runs alongside the first. The moment the second project's tunnel client connects, either project can take a member's call. That happens in the step that runs this command, with the new project's name in `NEW`:

```bash
docker compose -p "${NEW:?}" up -d && sleep 5 && docker compose -p "$NEW" logs tunnel-client
```

The tool-call test comes one step later, so the new project can already be serving members while it's still untested. If that log check or the test fails, she removes the project with `docker compose -p "${NEW:?}" down` and undoes or corrects the edit immediately.